**Repositories added mid-session on a Claude Code self-hosted runner**

A repository added partway through a Claude Code self-hosted session is cloned by Claude itself, using `git clone` over HTTPS. On a runner started without `--use-anthropic-git-proxy`, that clone fails with a git authentication error when nothing on the host can read the repository. To avoid the failure, select every repository the session needs at creation time, so that the runner or your `checkout` lifecycle hook does the cloning. Self-hosted environments run cloud sessions on runners inside your network and are in public beta on Team and Enterprise plans.